A freelance data analyst linked several outside tools in her claude.ai account and got used to seeing them in her terminal sessions. For a new contract she switched to the client's Anthropic API key, and that morning those linked tools were gone.

This is expected behavior in Claude Code. MCP connectors from claude.ai load only when your claude.ai subscription is the active authentication method. Holding a subscription is not enough; it has to be the method that the session is authenticating with. While she works with the client's Anthropic Console API key, or through a provider such as Amazon Bedrock or Microsoft Foundry, the claude.ai connectors don't load. To get them back, she makes her claude.ai sign-in the active method again. MCP servers in general remain available in Claude Code on every provider, so the restriction concerns the connectors from claude.ai specifically.